**Carrying an old `contextTokenThreshold` over to the new TypeScript SDK**

Automatic compaction at a token threshold still works in the Claude TypeScript tool runner after the move to API version `2026-10-21`, but the number moves to a new place. Take the threshold from the removed client-side option and put it in a server-side trigger, raising it if it was under the 50,000-token minimum.

```typescript
// Before
const runner = client.beta.messages.toolRunner({
  // ...
  compactionControl: { enabled: true, contextTokenThreshold: 100_000 }
});

// After
const runner = client.beta.messages.toolRunner({
  // ...
  betas: ["compact-2026-01-12"],
  context_management: {
    edits: [{ type: "compact_20260112", trigger: { type: "input_tokens", value: 100_000 } }]
  }
});
```

The edit responsible is `compact_20260112`, a beta feature switched on with `compact-2026-01-12`.